**When speed can't separate two Claude API configurations, does staying close to my current setup beat being cheaper?**

No, cost ranks ahead of that, and quality ranks ahead of both. In a measured latency search, where many latency changes are weighed on an eval, two configurations are tied when the test you chose in advance for a difference in seconds cannot separate them. The tie is then settled in this order:

1. Higher quality.
2. Lower cost.
3. Fewer changes from the baseline, meaning your current setup.

So the configuration nearer to what you run today wins only when quality and cost leave the tie unsettled. This order is one of the decision rules written down before the first comparison.